Repeated prompts for the same network host went away in Claude Code 2.1.191, released June 24, 2026. Earlier versions re-prompted each time a connection was made. After the change, answering "Yes" once kept the host allowed for the remainder of that session. The prompt that received this session-long memory was the sandbox network permission dialog.